Luis, a customer success manager, wants to follow the people who advocate for his product inside client companies, but he has never kept a list of them.

The watchlist skill in the Common Room plugin has Claude propose a champion set from what the workspace already has:

- contacts tagged "Champion" or similar, with tags looked up through commonroom_list_objects using objectType Tag
- a Champion or Economic Buyer Spark persona
- contacts on closed-won opportunities, if Salesforce opportunities are mapped
- power users by product usage
- a segment the seller names

If Luis's workspace doesn't map Salesforce opportunities, the closed-won option is unavailable. Choosing a set matters because the skill's job-change query runs on it, and without a champion set departures can't be found.